A technical writer is documenting her company's new support assistant, which calls an AI model through Microsoft's cloud. One line of the document is still blank: which company actually runs the model and handles the requests sent to it? She had assumed that the cloud provider does both.

The assistant uses Claude in Microsoft Foundry, hosted on Azure, and for that offering the name to write is Anthropic. Anthropic's changelog states: "Anthropic operates the inference and is the data processor." Inference means running the model on a request to produce a response, and the data processor is the party that processes the data involved.

Her document can therefore list the roles separately. Azure provides the hosting along with the authentication, billing, and governance controls. Anthropic operates the inference and acts as data processor.